**Q: I've been avoiding tool-result clearing on the Claude API because I figured anything it removes is gone for good. Is that right?**

Only when the tool can't be called again. Tool-result clearing, the beta context edit `clear_tool_uses_20250919`, removes old tool results from the context window but keeps the record that the call happened. As long as the tool is re-callable, clearing is lossless: an agent that needs a cleared file read can simply read the file again. The condition matters, though. For results that aren't easily re-fetchable, such as ephemeral API responses or uploads, try compaction (summarizing the conversation) over clearing. And if you notice the agent re-reading what was just cleared, tune the edit's `keep` and `trigger` settings.